**`oidc.email_claim` (Claude apps gateway)**

`email_claim` names the claim of the OpenID Connect id_token from which the Claude apps gateway takes the user's email. The field is optional in `gateway.yaml`, and its default is `email`. Some identity providers, ADFS among them, emit `upn` instead. Three forms are accepted: a flat key, a JSON Pointer, or a list of fallback keys, in which the first key present is the one used.

```yaml
oidc:
  email_claim: [email, upn]
```